**Q: The model answered my MCP sampling request with tool calls. How do I send back the results?**

Send a follow-up `sampling/createMessage` whose `messages` hold the original user message, an `assistant` message with the `tool_use` blocks, and a `user` message with `tool_result` blocks. Each `toolUseId` matches a `tool_use` block's `id`:

```json
"messages": [
  { "role": "user", "content": { "type": "text", "text": "What's the weather like in Paris and London?" } },
  { "role": "assistant", "content": [
    { "type": "tool_use", "id": "call_abc123", "name": "get_weather", "input": { "city": "Paris" } },
    { "type": "tool_use", "id": "call_def456", "name": "get_weather", "input": { "city": "London" } }
  ] },
  { "role": "user", "content": [
    { "type": "tool_result", "toolUseId": "call_abc123", "content": [{ "type": "text", "text": "Weather in Paris: 18°C, partly cloudy" }] },
    { "type": "tool_result", "toolUseId": "call_def456", "content": [{ "type": "text", "text": "Weather in London: 15°C, rainy" }] }
  ] }
]
```

The Model Context Protocol specification's example groups several calls and results into single messages and includes `tools` again, which requires `ClientCapabilities.sampling.tools`. Sampling is deprecated as of version 2026-07-28 (SEP-2577).